Two companies' systems are involved in a Claude call through Microsoft Foundry, so locating one request quickly takes an identifier pair. The body will not look unusual, as it uses the standard Claude API format with its `usage` object. Look in the HTTP response headers instead, and hand both values to support: `apim-request-id` (Azure API Management) and `request-id`.